A ticket reads only, "Deploy the elevator-maintenance planner on Microsoft Foundry." The planner gives Claude Opus 4.5 a set number of tokens to reason with, and the developer can't approve the deployment until the ticket says who hosts it.

Support for extended thinking (`thinking.type: "enabled"` with `budget_tokens` on the Messages API) differs between Foundry's two hostings:

- **Hosted on Azure:** Claude Haiku 4.5 is available, and no other model is listed.
- **Hosted on Anthropic:** Claude Opus 4.5 and Claude Haiku 4.5 are available, while Claude Opus 4.6 and Claude Sonnet 4.6 are deprecated.

To keep Claude Opus 4.5 with its budget, the planner belongs on the Anthropic hosting. On the Azure hosting, keeping a budget means switching to Claude Haiku 4.5. Either way the setting is legacy: adaptive thinking is the recommended alternative, and Claude 4.7 and later models reject budgets with a 400 error.